`match_subject_prefix` is a reason that the Claude Console's Authentication events tab gives for a failed Workload Identity Federation exchange. With Idira Secure Workload Access (SWA), start from the `sub` claim of the JWT-SVID, the short-lived token that SWA issues. If `sub` is the SPIFFE ID of your workload, or of its spiffe-helper (the tool that keeps a current JWT-SVID in a file), update `subject_prefix` on the federation rule so that it matches that ID.